**The `bundle_id` path parameter of Get Bundle Repositories**

`bundle_id` is the only path parameter of Get Bundle Repositories, the beta Claude API endpoint that lists the GitHub repositories a Claude Tag Bundle grants Claude access to. It is a string that holds the Bundle's identifier, which starts with `capp_`. An example value is `capp_011CZkZjLP1cWxj5EtMmdgbq`. The parameter fills the placeholder in this path:

```
GET /v1/organizations/claude_tag/bundles/{bundle_id}/repositories
```